**Two failures, only one cleaned up for you**

A refused turn and a schema-mismatched response both call for a new Claude API message thread (beta), but the cleanup differs. For the refusal, the turn isn't kept and the next turn begins a new thread automatically. For the mismatch, the faulty `assistant` message can still sit at the end of the params, and removing it from `messages` ahead of creating the new thread is your job. This split describes the SDK thread helper, the SDK utility that creates and continues threads.